**Custom OpenTelemetry collector for Claude for M365: content received**

A custom OpenTelemetry collector is a destination an organization configures for the Claude for M365 add-in's traces and logs. When it is set in the claude.ai admin console, in the manifest, in Entra ID claims, or by the organization's bootstrap endpoint, it receives prompt content and tool inputs and outputs. That path skips, by design, the allowlist filter that strips unlisted fields from traces and logs sent to Anthropic. A collector named in an administrator-managed settings document follows a different rule and gets only the content that document selects.